**One example skill for valuation, sensitivity, simulation and scenarios**

An analyst might want Claude to discount a company's cash flows into a full valuation, check how much that figure moves when an input changes, express risk through probability distributions, and compare best, base and worst outcomes. Those four jobs are DCF (discounted cash flow) valuation, sensitivity analysis, Monte Carlo simulation and scenario planning. A single developer-uploaded custom skill covers all of them in the Claude Cookbook notebook "Building custom Skills for Claude", published October 15, 2025, where it is called the Financial Modeling Suite.